An open-source starter template for Azure chatbots needs a "before you ship" paragraph, and its maintainer has no idea what kinds of apps people will build from it. He wants to state whose rules cover the Claude calls.

For Claude in Microsoft Foundry, which offers Claude models through Azure-native endpoints, three statements belong in that paragraph. Customers are subject to Anthropic's data use terms, found at https://www.anthropic.com/legal. Anthropic acts as an independent processor for Microsoft. Anthropic provides its safety and data commitments.

One warning goes with them, and its timing matters. Any team that has data retention or HIPAA requirements should check how data is handled on Claude in Microsoft Foundry before it sends data. The maintainer places that line above the template's first sample request, so adopters read it ahead of their first call.